**Odd one: after we enabled the Claude Enterprise IP allowlist, claude.ai loads fine behind our proxy, but Claude in Chrome and Cowork don't. What did we miss?**

Check how your proxy routes `bridge.claudeusercontent.com`. Four features connect through that host: Claude in Chrome, Cowork, Remote Tools, and work across apps in the Office add-ins. The Claude Enterprise IP allowlist (beta) compares each covered request's public IP address with your listed ranges. A proxy may send `bridge.claudeusercontent.com` out through an address that differs from the one it uses for `claude.ai` and `api.anthropic.com`. If yours does, add that second address to the allowlist as well.